# Design note: client versions and the text of a Claude Code permission request

A Claude Code channel server that relays tool-approval prompts receives two free-text fields, `description` (a summary of the call) and `input_preview` (the tool's arguments as JSON-shaped display text). Their content depends on the Claude Code client version, so a renderer serving mixed clients should expect all three tiers below. Channels are in research preview.

| Client version | Treatment |
| - | - |
| Before v2.1.211 | `description` is relayed raw. `input_preview` is cut to 200 UTF-16 units with a trailing ellipsis. |
| v2.1.211 or later | Both fields are sanitized and limited to 3,500 code points. |
| v2.1.234 or later | Credential masking and the `(value unserializable)` marker are added. |

**Sanitizing, from v2.1.211.** Claude Code neutralizes direction-override characters, invisible characters, and lookalikes of quotes and angle brackets. Every run of whitespace collapses to one space.

**Length, from v2.1.211.** Text of up to 3,500 code points arrives whole. Anything longer arrives as its start and its end around a counted `⋯ N code points elided ⋯` marker, so the approver still sees how a long command finishes. In `input_preview`, each top-level field gets the 3,500 limit separately, and the JSON's own structural quotes are kept.

**Unsafe values, from v2.1.234.** A preview value that can't be serialized safely, such as a circular structure or an extremely large array, is replaced by `(value unserializable)`. Its key is still delivered, and sibling fields are untouched.

**Credentials, from v2.1.234.** A recognizable provider token, such as an API key or personal access token, becomes `[REDACTED]` in either field. Two kinds of secret still arrive unmasked: those without a recognizable prefix, and those that span whitespace, such as a private-key block.